A catering business glues its systems together with a drag-and-drop automation tool that can send web requests. Its developer is filling in two request blocks, one to read the menu-costing agent's backlog and one to cancel a job, and is unsure which credential and header to enter.

For a Claude Managed Agents self-hosted environment, where the caterer's own worker runs the agent's tools, the two REST requests are:

```
GET  /v1/environments/{id}/work/stats
POST /v1/environments/{id}/work/{work_id}/stop
```

Each carries the `managed-agents-2026-04-01` beta header. Each authenticates with `x-api-key`, because these are control-plane calls. The environment key, which is generated in the Console and given to the worker as `ANTHROPIC_ENVIRONMENT_KEY`, is the wrong credential here.

Placement matters as well. The automation tool should send the requests from outside the worker host, since `ANTHROPIC_API_KEY` set on that host is exposed to agent tool calls.